**`if` holds one rule in Claude Code hooks**

The `if` field of a Claude Code hook handler, which filters when the hook runs, contains exactly one permission rule. It has no `&&` operator, no `||` operator, and no list syntax for joining rules together. When several conditions are needed, each one gets its own handler in the inner `hooks` array, as in this `PreToolUse` configuration:

```json
{
  "hooks": {
    "PreToolUse": [
      {
        "matcher": "Bash",
        "hooks": [
          { "type": "command", "if": "Bash(git *)", "command": "/path/to/check.sh" },
          { "type": "command", "if": "Bash(rm *)", "command": "/path/to/check.sh" }
        ]
      }
    ]
  }
}
```